To try the support-agent exercise in Anthropic's agent-sdk-workshop repository, where an agent triages tickets and chooses between resolving and escalating them, first change to the root of the repository. From that directory, call the `workshop` command with the `breakout` argument followed by the name of the exercise, which is `customer-support`:

```bash
./workshop breakout customer-support
```